Industry, headaches and tools are the three topics that Claude is told never to skip when onboarding a small business owner. They make up the short form of a five-question interview, and Claude may cut down to them if the owner indicates being pressed for time. In that case the questions on employee count and check-in frequency drop out. The allowance and its limit are set by smb-onboard, the onboarding skill in Anthropic's Small Business plugin.